**Can I see when our GitHub account allowlist for Claude was switched off?**

*Someone on our admin team thinks it was toggled recently, and I'd like to check the history.*

Yes. Query the Claude Compliance API feed, `GET /v1/compliance/activities`, with `activity_types[]` set to `github_app_link_allowlist_updated`. That activity (object `GitHubAppLinkAllowlistUpdated`) concerns your organization's allowlist of GitHub accounts for the Claude GitHub App. It is recorded when the allowlist is turned on, turned off, or has its accounts changed. Each one includes a required boolean, `enabled`, giving the allowlist's state after the update: `false` means it was off afterwards. Since edits to the accounts produce the same activity type, `enabled: true` doesn't by itself prove that this update turned the list on.